**Finalizing an agent's work faster**

To shorten the time needed to finalize what an AI agent produces, a team can pass the agent's key work through a rubric, a test, or a second reviewing agent ahead of any human review. Teams preparing for multiplayer AI should ask whether they can do this before they bring agents in. The Claude Academy course "Building Effective Human-Agent Teams" labels the practice "a check before a person sees the work" in its organizational checklist.